**Worked example: reading a payroll posting confirmation**

Once payroll is posted to the ledger, the payroll-prep skill in Anthropic's small-business plugin (GitHub repository anthropics/knowledge-work-plugins) has Claude confirm the result in plain terms. Its Books Sync reference gives this sample:

> Posted to QuickBooks, March 20: USD 9,840 wages, USD 812 employer taxes, USD 10,652 cash.
> USD 7,210 allocated across four jobs, USD 2,630 unallocated.
> Entry balances and matches the Gusto debit.

**Line one: what was posted.** It lists wages, employer taxes and cash. The first two correspond to the two debits in a standard payroll journal entry. Wages expense (or job cost) is drawn from gross wages by person, as allocated. Employer payroll tax expense covers the employer share only.

**Line two: where the labor went.** The USD 7,210 and USD 2,630 add up to the USD 9,840 of wages. For a business that tracks labor to jobs, wages expense is divided by the job hours already recorded on timesheets. Claude uses fully burdened cost when the owner has provided a burden rate (a loading on top of wages), and otherwise allocates raw wages with a label saying so. Hours that carry no job go to unallocated labor, where they stay visible so the owner can see how much is drifting there. The skill treats a large unallocated bucket as worth reporting in itself.

**Line three: whether it ties out.** It states that the entry balances and that it matches the payroll provider's debit, here from Gusto.

Had any of these three failed to line up, the skill would have Claude say so openly and not smooth it over.